`output_config.effort` is the Messages API request setting that controls how many tokens Claude spends on a response. With no value, the model's default level applies. On Amazon Bedrock, the Messages API offers it for eleven models: Claude Fable 5.1, Claude Mythos 5.1, Claude Fable 5, Claude Mythos 5, Claude Opus 5.5, Claude Opus 5, Claude Opus 4.8, Claude Opus 4.7, Claude Sonnet 5.5, Claude Sonnet 5 and Claude Haiku 5.5. Amazon Bedrock (bedrock-runtime) is a separately listed platform with a different model list.